Before moving a self-hosted Claude Managed Agents deployment from 0.15.0 or earlier to a later release such as 0.20.0, check three places for an outdated name: scripts, imports, and alerts. Any of them that names a command or an SDK helper package needs an edit, because releases after 0.15.0 changed the name. Where the old text says `cma-onprem`, the new name is `cma-server`.